**Decision Guide: Choosing a Brand Tone Skill for Copy That Already Exists**

The Claude marketplace on claude.com lists a plugin named Brand Tone Skills - Automations.app. Its 12 AI agent skills are independent, and together they address brand tone strategy, voice and tone guides, messaging, on-brand copy, terminology, product microcopy, localization and consistency review. When the copy has already been written, the following questions point to three of those skills.

**Does one approved message need to appear in several channels?**
Choose `brand-voice-channel-adaptation`. It turns a single approved message into consistent variants for website, email, social, in-app and sales use, giving each the structure and tone suited to its channel. The listing names coordinated campaigns and editorial rollout as the occasions for it.

**Does the copy need to reach another language or market?**
Choose `brand-voice-localization`. This skill adapts brand copy that you supply while preserving the brand voice, factual meaning, terminology and cultural suitability. Translation review and localization are among its uses.

**Does a batch of copy need to be checked?**
Choose `brand-voice-consistency-review`. You supply the approved voice rules, terminology and claims evidence, and the skill reviews the batch against them. It identifies brand drift, ranks concrete revisions by priority and keeps a transparent audit rubric.

The starting material also separates the three. Channel adaptation begins with one approved message, localization begins with supplied brand copy, and consistency review begins with a batch of copy together with the standards it is measured against.